**What is this `mcp_tool_listing` block, and how should my Python parser deal with it?**

It shows up when you add an MCP connector server partway through a Messages API conversation (beta). For every server whose tool list the API fetched, the response opens with one `mcp_tool_listing` block. Its `mcp_server_name` field identifies the server, and its `tools` field lists that server's tools.

Since these blocks come first, code that grabs `content[0]` expecting the reply text reads the wrong thing. Loop over the `response` returned by `client.beta.messages.create` and branch on each block's `type`:

```python
for block in response.content:
    if block.type == "mcp_tool_listing":
        print(block.mcp_server_name, [tool.name for tool in block.tools])
    elif block.type == "text":
        print(block.text)
```